# Checkpoints: where tres-wallets-upload waits for the user in its exchange flow

The tres-wallets-upload skill belongs to the TRES Finance plugin for Claude Code. Its exchange flow connects exchange accounts to Tres Finance in six steps: showing the integration guide and choosing an exchange (EX-1), fetching the required credential fields (EX-2), collecting credentials in conversation (EX-3), queuing accounts (EX-4), obtaining final confirmation (EX-5) and creating the accounts in a batch (EX-6). Between the exchange selection and the creation call, three checkpoints depend on the user's answer.

**Checkpoint 1, in EX-3: permissions and terms.** Credentials are not accepted until two yes/no questions are answered. One asks the user to confirm that the API key has read-only permissions, and the other asks for agreement to the Tres Finance Terms of Service. The skill tells Claude to proceed only with both confirmed.

**Checkpoint 2, in EX-4: add or upload.** The account is stored in a pending queue, and the running queue is displayed as a brief list. The user then chooses between adding another exchange and proceeding to upload. Choosing to add sends the flow back to EX-1, and the queued accounts are preserved.

**Checkpoint 3, in EX-5: final review.** Claude presents every queued account in a plain-text summary:

```
Ready to connect the following exchange accounts to Tres Finance:

1. My Binance Account (BINANCE_EXCHANGE)
2. Kraken Main (KRAKEN)

Shall I proceed?
```

Account creation waits for an explicit reply such as "yes", "confirm" or "go ahead".